LawVu's integration for Claude has six tools with "contract" in the name, as shown in its Claude marketplace listing:

- `create_contract`
- `get_contract`
- `get_contract_creation_schema`
- `join_contract`
- `add_contract_status_message`
- `delete_contract_status_message`

LawVu is a platform for in-house corporate legal teams, and contract lifecycle management is one of the functions it says it combines with matter management, spend, intake, documents and a knowledge base.